Exigent risk of serious harm is among the three narrow grounds on which Anthropic may preserve specific records outside a customer-managed encryption key (CMEK), using Anthropic-managed encryption. Examples include CBRNE weapons development, offensive cyberattacks, and imminent threats of violence. The other two grounds are a legal requirement to retain records and violations of Section D.4 of Anthropic's Commercial Terms of Service or equivalent terms.